**Q: If I add a Claude Tag bundle to one Slack channel, that replaces whatever the workspace had for that channel, right?**

No, bundles add up. Claude Tag has three levels, called scopes, and bundles stack downward through them. The **Slack** scope is the baseline that every channel gets. A workspace inherits **Slack** plus its workspace-level bundles. A channel gets **Slack**, its workspace's bundles, and any bundles added to the channel itself.

For example, a public channel called general with no bundle of its own gets the baseline plus the workspace bundle, while a private channel with its own bundle gets all three layers. Sharing changes this: in a channel shared across workspaces in your Enterprise Grid, bundles on the channel or its workspace don't apply.